**Odd one: the same script calls the Claude API fine from one Managed Agents cloud sandbox and gets rejected from another. Both have `limited` network access. What explains the difference?**

A staged rollout is a likely cause. On December 15, 2026, the Claude API started rejecting more calls from Claude Managed Agents cloud sandboxes with `limited` network access. The errors reach sandboxes in stages, so one sandbox can see them before another does.

One example of a rejected call is a call made with another organization's API key or token, so check whose credential the script uses. That is only one example of the restricted calls. Don't treat the working sandbox as proof that the call is allowed. Review the Claude API restrictions for limited sandboxes and move the affected calls.